The sales team at a veterinary practice software firm keeps asking for proof from existing clients, and marketing has one old testimonial to offer. Everyone assumes someone else is contacting satisfied clinics. Rahul, who heads marketing, needs to fix that.

Kowalah, a Claude marketplace plugin for marketing team leaders, includes the `customer-advocacy` skill for this gap. Its description begins: "We need case studies, references and reviews. Who's asking customers?" The skill helps run, improve or set up a sequence of work in which the team finds happy customers, asks them at the right moment, gets their approval and produces the story. Rahul has no process today, so he would use it to set one up. A team that already gathers case studies could use the same skill to run or improve its existing approach.